The `k12-lesson-differentiation` skill in Anthropic's k12-teacher-skills repository organizes a lesson's Design canvas by document. Each document gets its own canvas page with a plain name, such as "Teacher plan", "Group A worksheet", "Group B worksheet" or "Group C worksheet". All of a document's artboards, each standing for one printed sheet, stay on that document's page, and the canvas opens on the first document's page. Exporting one page's artboards therefore gives exactly that document.